**`Role` and `Content` on the C# `MessageParam` union (SDK v13)**

In v13 of the Claude API C# SDK (API version `2026-10-21`), the `MessageParam` union still exposes `Role` and `Content`, but only for reading. `Role` holds a `MessageParamRole`, or a `BetaMessageParamRole` in beta:

```csharp
// Before
if (message.Role.Value() == Role.Assistant) { }

// After
if (message.Role.Value() == MessageParamRole.Assistant) { }
```

`BetaMessageParam.Content` can be `null`, since `Content` is optional on `BetaSystemMessageParam`. Because neither property can be set on the union, a `with` expression belongs on the role's class, which `TryPickUser`, `TryPickAssistant`, `TryPickSystem`, `Switch`, and `Match` provide.